**Q: Solo developer here. Agent Skills sound like an enterprise feature for corporate branding, so is there anything in them for me?**

A: Agent Skills, which are organized folders of instructions, scripts and resources that extend Claude through the Claude API, fit personal work as well as organizational work.

Individuals use them for custom document templates, specialized data pipelines, and conventions for code generation or deployment. If you have a fixed way of laying out a document or shipping code, that falls within these uses.

Branding is one of the organizational uses: companies apply brand formatting to documents with Skills. They also structure notes and reports around company templates and run company-specific analytical procedures. In either case, the Skill is specified in the `container` parameter of a Messages API request and requires the code execution tool.